Deciding which marketing channels a campaign should use comes down to five questions. Where does the audience spend its time? Which buying stage is the target, and does that call for awareness or conversion channels? What budget exists, given that paid channels cost money and owned or earned ones cost time? Which content assets exist or can be produced? What worked before, according to historical data where there is any? These are the Channel Selection Criteria of the campaign-plan skill in Anthropic's marketing plugin, which ranks the audience's location above the marketer's own comfort with a channel.